**Is there an Anthropic course for scientists, and how long is it?**

Yes. Claude Academy offers AI Fluency for Scientists, which is currently in beta. It is a structured program that teaches you how to approach your work in an AI-fluent way. The course has 40 lessons and takes about 3 hours in total.

Keep one limitation in mind if you are collecting credentials: AI Fluency for Scientists (beta) does not award a completion badge. You take it for the skills and for what you build along the way, and finishing all 40 lessons will not give you a badge to display.